A recruiting startup's TypeScript backend pulls candidate details out of cover letters. The developer asks Claude for JSON in the prompt, strips stray text with a regex, and still sees crashes when a field goes missing.

Structured outputs on the Claude API replace that cleanup. Their JSON outputs feature makes Claude's response follow a schema sent in `output_config.format`. In the TypeScript SDK, the schema can be written in Zod: import `zodOutputFormat` from `@anthropic-ai/sdk/helpers/zod`, wrap the Zod schema in it, and hand the result to `client.messages.parse()` as the format.

```typescript
import { z } from "zod";
import { zodOutputFormat } from "@anthropic-ai/sdk/helpers/zod";

const CandidateSchema = z.object({
  name: z.string(),
  email: z.string(),
  open_to_relocation: z.boolean()
});

const client = new Anthropic();
const response = await client.messages.parse({
  model: "claude-opus-5-6",
  max_tokens: 1024,
  messages: [{ role: "user", content: "Extract the candidate: Ana Ruiz (ana@example.com), happy to relocate." }],
  output_config: { format: zodOutputFormat(CandidateSchema) }
});

console.log(response.parsed_output);
```